**Q: My fallback model needs a different thinking setup from my main model. Can I configure that per fallback?**

Yes. In the Claude API's beta Messages API (`POST /v1/messages`), `fallbacks` lists substitute models that the server tries when the requested model declines for policy reasons. Each entry has its own optional `thinking` field. It accepts the same four types as the request (`enabled`, `disabled`, `between_tools`, `adaptive`) or `null`.

```json
{
  "fallbacks": [
    {"model": "<fallback model>", "thinking": {"type": "adaptive"}}
  ]
}
```

The field's rules apply with the `server-side-fallback-2026-07-01` beta header. If you leave it out, the attempt uses the request's `thinking` when the fallback model supports that type. Setting `null` selects the type that the fallback model uses when a request omits `thinking`. On models that don't support fallbacks, a list of fallback models returns a 400 error.